A unit-test generator for large codebases shows its users a cost breakdown per job. After one job pauses mid-file and gets continued, the developer has to decide which column each piece of the already-written text belongs in.

The job runs on Resumable Messages, a beta feature where a resuming request picks up a paused turn. On that request, earlier output that the model sees is billed as input, and it falls into two groups. The incomplete block, meaning the block that was unfinished at the pause, counts toward `input_tokens`. Complete blocks are handled differently when prompt caching is in use: those up to a cache breakpoint count as cache writes or cache reads.

For the breakdown, the half-written block belongs under `input_tokens`, and finished blocks up to the breakpoint belong in the cache columns.